Before Anthropic opens access on Claude Models on Google Cloud (Anthropic managed), it needs two things from an organization: accepted terms, and a record stating that the organization processes no protected health information (PHI). You supply the record by following the Verification Portal's PHI prompts, or, if none appear, by asking your Anthropic account team to add it. The cost is that HIPAA readiness is ruled out for the organization. Don't confirm it for your current organization if your company has both a BAA and Legacy Zero Data Retention. These conditions gate the beta Enterprise Frontier Safeguards (EFS).